# Code review: an async wrapper applied to every custom tool

This Python helper belongs to an agent that uses async tools on the Claude API with a supporting model and the wait tool declared. An async call gets a *running result* first and one or more *late results* afterward.

```python
def start(call, job):
    return {"type": "tool_result", "tool_use_id": call["id"],
            "content": f"Started job {job.id}. Still running.", "status": "running"}

def finish(job, tools):
    tools[:] = [t for t in tools if t["name"] != job.tool_name]
    return {"type": "tool_result", "tool_use_id": job.id, "content": job.output}
```

**Wrong identifier.** `finish` puts the application's job ID in `tool_use_id`. A late result is matched to its call by the `tool_use_id` of the earlier call, so store `call["id"]` and use it here. Omitting `status` is fine, because a final result doesn't need one.

**Definition removed.** Filtering the tool out of `tools` makes the request return a 400 error. The definition must be present in every later request of the conversation, including after the call has ended. If the aim is to stop Claude from calling it again, use mid-conversation tool changes.

**No exemption for `tool_reference`.** One of the wrapped tools returns `tool_reference` blocks. Neither a running result nor a late result can hold them. Skip `start` for that tool, let it finish, and answer with one final result as the call's first result. In other respects, running and late results accept the same `content` as any `tool_result` block.

**Nothing marks the call closed.** Record that `finish` ran, and discard output that the job emits afterward, since nothing may follow a final result.

**History.** Wherever `messages` is pruned, a running call keeps all of its results. An ended call keeps the call and its first result as long as a later result of it remains.